The `matcher` field of a Claude Code hook filters when the hook fires, and the characters it contains decide how it is read. `"*"`, `""`, or no matcher at all matches every occurrence of the event. A value made only of letters, digits, `_`, `-`, spaces, `,`, and `|` is an exact string, or a list of exact strings split on `|` or `,` with optional surrounding whitespace. Any other character makes it an unanchored JavaScript regular expression. `FileChanged` and `StopFailure` use a narrower exact-match set.